Unit tests for a hospital-cafeteria menu planner, written in Java, only construct the Claude request and never send it. They pass after a developer gives a field a format name of their own invention through `@Schema`, and the team assumes the schema is good.

That assumption goes too far. With structured outputs in the Claude Java SDK, `outputConfig(Class<T>)` validates the class-derived JSON schema locally, without a request. The local check looks for unsupported constraint keywords only and doesn't validate constraint values. An unsupported `"format"` value might therefore pass locally and then cause a remote error, because the Claude API validates the schema again on receiving the request.

Send a real request to exercise remote validation, and use a supported format value:

```java
@Schema(format = "date")
public String servingDate;
```